A developer adds a "space remaining" meter to a research notebook built on Claude Haiku 4.5 with thinking and tools. His meter subtracts the whole finished lookup, reasoning and results together, when the user asks the next question, and the reading is too optimistic.

Only one piece should come off. Claude Haiku 4.5 is a model on which the Claude API strips previous thinking blocks, the blocks containing Claude's reasoning. At a new user turn following a tool use cycle, those earlier thinking tokens cease to count toward the context window. Everything else from earlier turns still takes space: tools, user messages, text responses, tool use blocks and tool results. The thinking block Claude writes in the current `assistant` turn counts as well.

The fix is to remove just the previous thinking from the total, keep the rest, and add the current turn's thinking.